**Choosing a name and a region for an EFS bucket on Amazon S3**

An infrastructure team is preparing customer-owned storage, the Enterprise Frontier Safeguards (EFS, beta) feature that places a workspace's Sealed Safety Data in the customer's own cloud account. The team plans to let the setup file from the Claude Console create the bucket. Because the Admin API accepts a registration before the bucket has been created, and the Console builds the setup file from the registered details, the name and region get decided on paper first. They go into the `provider_config` object of the registration.

The house convention produces names such as `Acme.Claude.Retention`. That can't be a `bucket_name`. Only lowercase letters, digits and hyphens are permitted, so the dots and the capitals both have to go. The length must fall between 3 and 63 characters, the first and last characters must each be a letter or digit, and the name must be globally unique.

Someone suggests `acme-archive`, the name of a bucket the team already owns. It has a valid shape, but it is ruled out here: when the setup file is what creates the bucket, the name of a bucket you already own must not be reused. The team picks `acme-claude-retention`.

Three fields remain:

```json
{
  "type": "aws",
  "account_id": "111122223333",
  "bucket_name": "acme-claude-retention",
  "region": "us-east-1"
}
```

For S3, `type` is `aws`. The `account_id` is the 12-digit ID of the AWS account that owns the bucket. The `region` must be one of the regions that Anthropic supports, and it must be where the bucket really ends up. If the registration gives one region and the bucket sits in another, activating the bucket fails.